To support an agency's ATO process, meaning its authority to operate review, security teams and authorizing officials receive audit logs and documentation. Administrators, for their part, are able to allocate and control spending across departments and to set configuration defaults. These are the governance controls that Anthropic describes as purpose-built for public sector agencies in Claude for Government.